**I pass `organization_id` to download plugin archives from child orgs with a parent-wide key. Some calls return 400 and others 404. What separates the two?**

On the Plugins API's Download Plugin Version Archive endpoint (`GET /v1/organizations/plugins/{plugin_id}/versions/{version}/content`), they point at different problems with `organization_id`. A value that is neither a UUID nor an `org_`-prefixed ID returns a 400, so check the format first. An organization that is not a child of the key's parent returns a 404, and so does one where the Plugins API is not available. The API is limited to Claude Enterprise organizations and excludes Claude Console organizations and those with HIPAA readiness enabled. A parent-wide key here means a `read:org_audit` or `read:compliance_org_data` key created for all of the parent's linked organizations.